When a 400 error from the Claude API names a keyword you never wrote, look at where the schema came from. An MCP server can publish a schema with keywords outside JSON Schema, and structured outputs reject most of them, including `nullable` here:

```json
{ "type": "integer", "nullable": true }
```

Nothing strips such keywords from a tool marked `strict: true` or from a raw schema, so you have to take them out yourself. In this case, `"type": ["integer", "null"]` carries the meaning. These are called nonstandard keywords. Claude 5.5 and earlier models differ in some rules.